**Questions and answers: the agents behind `modernize-assess`**

*What is the command for?*
`/code-modernization:modernize-assess` belongs to Anthropic's code-modernization plugin for Claude Code. Given `<system> [--show-secrets]` or `--portfolio <parent-dir>`, it answers "What am I dealing with?" through an inventory, complexity, debt and security findings, and a recommended modernization pattern.

*How many subagents does the deep analysis of one system use?*
Three, in parallel: two `legacy-analyst` agents and one `security-auditor`. Claude synthesizes their results after all three finish.

*What does the first `legacy-analyst` return?*
A structural map of the 5–12 major functional domains, showing which files belong to each and how the domains depend on one another. It comes as a markdown table and a Mermaid `graph TD` clustered with `subgraph`, capped at about 40 edges. The agent cites repo-relative paths and flags dangling references.

*And the second?*
The top 10 technical debt items ranked by remediation value, each with file:line. It looks for dead code, deprecated APIs, duplication, god objects, missing error handling and hardcoded config, and it masks credential values.

*What does the `security-auditor` scan for?*
Injection, auth weaknesses, hardcoded secrets, vulnerable dependencies and missing input validation. Its table is CWE-tagged and gives file:line and severity. Every credential appears as file:line plus a 2–4 character preview, never the value.

*How many agents does a portfolio sweep start?*
With the Workflow tool available, one survey agent per system, so 30 systems means 30 agents, and Claude reports that count first. Claude lists the subdirectories beforehand because the workflow script cannot access the filesystem, then calls `code-modernization:modernize-portfolio-assess` with `parentDir` and `systems`. If that name is unknown, it passes `scriptPath: "${CLAUDE_PLUGIN_ROOT}/workflows/portfolio-assess.js"`. With no Workflow tool, Claude gathers the rows itself.